A paralegal followed a coworker's instructions for letting Claude handle her document folders and restarted the app. Before asking for anything, she wants to see which actions Claude now has available.

What she set up is the Filesystem Server, a local Model Context Protocol (MCP) server, and Claude Desktop lists its tools, the actions Claude can perform with her approval. After the restart:

1. Click the "Add files, connectors, and more /" indicator in the bottom-left corner of the conversation input box.
2. Move the mouse over "Connectors".
3. Click "Manage connectors".
4. Select "filesystem" from the connector list.

The available tools appear there. The label "filesystem" is the friendly name given to the server in `claude_desktop_config.json`. If the server hasn't connected, she restarts Claude Desktop completely and checks that file's syntax.